Whether a Claude Managed Agents agent sits idle during tool calls or keeps working through them is settled once, at the moment its session is created. Updating the session afterward cannot reverse the choice in either direction. To pick the non-blocking behavior, called async tools, include the `async_tools` field in the create request, shown here with the Python SDK:

```python
session = client.beta.sessions.create(
    agent=AGENT_ID,
    environment_id=ENVIRONMENT_ID,
    async_tools={"type": "enabled"},
)
```